Mei has three different per-share answers for one company and her research note needs them reconciled. The valuation-methodologies reference of the initiating-coverage skill, in the equity-research plugin of Anthropic's anthropics/financial-services repository, uses a valuation bridge: one table presenting discounted cash flow (DCF), trading comps and precedent transactions together, with each method's enterprise value, equity value, price per share and weight.

Each price per share is multiplied by its weight, and the results are summed into a weighted-average price. In the illustrative example, DCF gives $42.00 at a 50% weight, contributing $21.00. Trading comps give $45.00 at 30%, contributing $13.50. Precedent transactions give $48.50 at 20%, contributing $9.70. The sum is $44.20 per share. With all three methods in a single framework, Mei's readers see each input as well as the blended figure.